**Do I need a special error parser for the spend limit endpoints?**

*I already have an HTTP wrapper for other Claude API calls and would love to reuse it.*

Your existing parser should fit, because errors from the Claude Enterprise Spend Limits API follow the standard Claude API error shape. Have it capture the `request_id` from the response body, and quote that value whenever you contact support about an error.

Confirm too that the wrapper sends the `anthropic-version` header on every request, since the Spend Limits API needs it each time. In a cURL request it goes alongside `x-api-key`, which carries your Enterprise Admin API key. The SDK and the `ant` CLI send `anthropic-version` for you.